**I heard listeners in the email-agent demo can trigger each other and have built-in rate limiting. How do I turn those on?**

There is nothing to turn on, because both are listed only as future enhancements. For listeners, the event-driven TypeScript scripts in the Claude Agent SDK email-agent demo, the full list of future ideas is:

- listener categories or grouping
- execution history and logs
- conditional chaining, where one listener triggers another
- rate limiting for high-frequency events
- a testing or simulation mode
- analytics such as trigger counts and execution times
- a user-level listener management UI
- templates or a marketplace
- multi-condition filters with AND/OR logic
- custom event types

Filtering is done in code inside each listener's `handler` function.